**Q: On a Linux box with no git, what exact command does the cwc-makers Cardputer setup use to fetch its repo?**

The `/maker-setup` command of the cwc-makers plugin uses one line for both macOS and Linux when `git` is missing:

```bash
curl -L https://github.com/moremas/build-with-claude/archive/refs/heads/main.tar.gz | tar xz && mv build-with-claude-main build-with-claude
```

Here `curl -L` downloads the `main.tar.gz` archive of moremas/build-with-claude and pipes it to `tar xz`, which unpacks it. The `mv` then renames the `build-with-claude-main` folder to `build-with-claude`, the directory from which the rest of the Code-with-Claude Makers Cardputer onboarding runs. This line is the fallback only. If `git` is available, `/maker-setup` has Claude run `git clone`, or `git pull` when the directory already exists.